Whoever publishes a knowledge base draft needs to know its origin, which existing articles overlap with it, which SME or team should check its technical accuracy, and when to revisit it. Anthropic's customer-support plugin gathers these under Publishing Notes, placed after the full article, which itself follows five metadata fields. The `/kb-article` skill lays the draft out this way:

```
## KB Article Draft

**Title:** [Article title]
**Type:** [How-to / Troubleshooting / FAQ / Known Issue / Reference]
**Category:** [Product area or topic]
**Tags:** [Searchable tags]
**Audience:** [All users / Admins / Developers / Specific plan]

---

[Full article content — using the appropriate template below]

---

### Publishing Notes
- **Source:** [Ticket #, customer conversation, or internal discussion]
- **Existing articles to update:** [If this overlaps with existing content]
- **Review needed from:** [SME or team if technical accuracy needs verification]
- **Suggested review date:** [When to revisit for accuracy]
```